**Q: I thought read-only shell commands never ask for approval in Claude Code. On Windows, one prompted me when Claude pointed it at `\\server\share\file`. Why?**

Your rule of thumb has an exception. In Manual mode, the permission mode where Claude Code asks you before actions run, a built-in set of read-only Bash commands normally needs no approval. On Windows, though, a read-only Bash or PowerShell command still prompts in Manual mode when one of its arguments is a UNC path, the `\\server\share\file` form that names another computer.

This prompt comes from a check that belongs to shell commands. It is separate from the network-path check that covers Claude's file-reading tools, such as Read, Grep, and Glob.